# Planning memo: does a model upgrade or a cloud move affect Anthropic SDK tracing?

Our support assistant calls `claude-opus-4-6` through Amazon Bedrock. Two changes are proposed: switching to `claude-opus-5-6`, and serving some traffic from another cloud. We depend on the Anthropic SDK's OpenTelemetry support, which records the SDK's requests and tool uses as spans (records of individual operations) that appear in our observability platform, nested inside our own application traces. This memo checks whether the feature covers each option.

**The model we are leaving.** `claude-opus-4-6` is supported. So are its 4.x relatives `claude-opus-4-8`, `claude-opus-4-7`, `claude-opus-4-5-20251101`, `claude-sonnet-4-6` and `claude-haiku-4-5-20251001`, so an intermediate step to a later Opus 4 version stays within the supported list.

**The model we are moving to.** `claude-opus-5-6` is supported, along with these alternatives:

- Opus: `claude-opus-5`, `claude-opus-5-5`
- Sonnet: `claude-sonnet-5`, `claude-sonnet-5-5`, `claude-sonnet-5-6`
- Haiku: `claude-haiku-5-5`
- Fable: `claude-fable-5`, `claude-fable-5-1`, `claude-fable-5-2`
- Mythos: `claude-mythos-5`, `claude-mythos-5-1`, `claude-mythos-5-2`, `claude-mythos-preview`

**The platforms under discussion.** The tracing feature has stable status on every candidate. For AWS, that covers Amazon Bedrock, Amazon Bedrock (bedrock-runtime) and Claude Platform on AWS. For Google, it covers Claude Models on Google Cloud in the Anthropic managed variant and in the Google managed variant. Microsoft Foundry and the Claude API itself are stable too.

**Conclusion.** OpenTelemetry tracing blocks neither the model change nor the cloud change. This check concerns the tracing feature only; whether a given platform offers a given model is a separate question that the infrastructure group should answer before we schedule the move.